# Decision guide: which request goes into an MCP `InputRequests` map?

In the 2026-07-28 Model Context Protocol (MCP) specification, a server that needs something from the client has one channel. Server-to-client requests like `elicitation/create`, `sampling/createMessage` and `roots/list` MUST go through Multi Round-Trip Requests (MRTR), where the server answers a client request by asking for input and the client retries with it. Sending them as independent requests is not an option.

Three types carry the exchange. The server lists its asks in `InputRequests`, signals that input is outstanding with `InputRequiredResult`, and receives the client's answers in `InputResponses`.

## Choose by need

| The server needs | Method | Request object |
| - | - | - |
| An answer from the user | `elicitation/create` | `ElicitRequest` |
| A model-generated message | `sampling/createMessage` | `CreateMessageRequest` |
| The client's roots | `roots/list` | `ListRootsRequest` |

Whichever you pick becomes a value in the `InputRequests` map, stored under a string key that the server assigns.

## Needing more than one thing

Kinds can be mixed in one map. A server can place an elicitation under `github_login` and a sampling request under `capital_of_france` and send both together.

## If the choice is sampling

```json
{
  "capital_of_france": {
    "method": "sampling/createMessage",
    "params": {
      "messages": [
        {
          "role": "user",
          "content": { "type": "text", "text": "What is the capital of France?" }
        }
      ],
      "modelPreferences": {
        "hints": [{ "name": "claude-3-sonnet" }],
        "intelligencePriority": 0.8,
        "speedPriority": 0.5
      },
      "systemPrompt": "You are a helpful assistant.",
      "maxTokens": 100
    }
  }
}
```

Expect the client's answer under `capital_of_france` to carry `role`, `content`, `model` and `stopReason`, the last with a value such as `"endTurn"`.